A developer building a recipe-digitizing app uploads many scanned cookbooks and wants to look up how fast uploads may go. She asks Claude Platform's Rate Limits API for that category through the Python SDK and gets nothing back:

```python
client = anthropic.Anthropic()

rate_limits = client.organization.rate_limits.list(group_type="files")
```

The filter isn't misspelled. `files` is a valid value for the `group_type` query parameter, but the response's `data` list is empty. The same happens with `token_count` and `skills`. Neither the organization list endpoint nor the workspace list endpoint returns the limits for the Files API, the Token Counting API, or the Skills API.

Her code therefore shouldn't read the empty list as "unlimited"; these endpoints simply don't report those limits. The other valid filter values are `model_group`, `batch`, and `web_search`. Like all calls to this API, the request needs Admin API credentials.